Kwame saved the Sentry setup ten minutes ago, and a release goes out tonight. As the QA lead, he would rather not discover during a real outage that Claude can't reach the error tracker. He wants a quick check that doesn't need anything to break first.

Claude Tag lets him verify the Sentry connector with a single question. He goes to a channel where the connector is on, starts a new thread, and sends:

```text
@Claude what can you access from this channel?
```

Sentry appears in the list once the connector is live. Both conditions matter: the channel must be one where the connector is on, and the thread should be new. New threads pick up the connector on their own, whereas in an existing thread he would have to ask Claude to use Sentry by name.